**Q: `key_file`, `key_secret`, `kms_key`: how do these differ in self-hosted Claude Managed Agents?**

All three concern the private key that your server uses to sign agent identity tokens, the short-lived JWTs that name an agent on its MCP calls. `key_file` points to a file, as in this settings excerpt:

```yaml
agent_identity:
  issuer: https://agents.example.com
  key_file: /run/cma-server/agent-identity/signing-key.pem
```

The other two keep the private key out of files. `key_secret` uses your secret manager, the store where the server keeps vault credentials. `kms_key` uses a cloud key management service, either AWS KMS or Google Cloud KMS. A team that already has a secret manager configured for the server can look at `key_secret`, and one that wants a KMS uses `kms_key`.